**Q: I point Claude Code at a custom `ANTHROPIC_BASE_URL`. It warned that it doesn't recognize my model ID, and now turns die around 200K with `Prompt is too long · automatic compaction failed`. My model's window is bigger than that.**

When Claude Code doesn't recognize a model ID, it assumes a context window, and the warning can name the one it assumed. If the model's real window differs, give Claude Code the real value.

For your exact combination, a custom `ANTHROPIC_BASE_URL` plus an error beginning `Prompt is too long · automatic compaction failed`, either set the model's context window or update to v2.1.299 or later. Before v2.1.299, Claude Code ended the turn with that message near the assumed 200K window instead of sending the request.